**Running a Python-based MCP reference server**

Starting a Model Context Protocol (MCP) reference server written in Python takes either one command or two. The one-command route, which is recommended, is `uvx`:

```bash
uvx mcp-server-git@2026.11.27
```

The two-command route installs the package with `pip` and then runs the module:

```bash
pip install mcp-server-git==2026.11.27
python -m mcp_server_git
```

These examples run the Git server at exact version 2026.11.27. The package name has hyphens, while the module name has underscores. An exact version should always be specified, looked up on PyPI and updated for security fixes; it does not pin dependencies.